A sandbox backend is what Claude Code needs to confine shell commands when you grant Bash or PowerShell to `claude plugin eval` (v2.1.269 or later). On a machine without one, Claude Code refuses each run instead of running it unconfined; the case shows a run error and usually scores 0. Native Windows has no backend, so shell-granting suites belong under WSL2. On Linux, install `bubblewrap` and `socat` first.